**Q: A teammate says the tunnel CA has to be ECDSA, another says RSA is fine. Who's right for MCP tunnels in Claude Enterprise?**

Each is right for one certificate option. The key rule for the certificate authority (CA) of a Claude Enterprise MCP tunnel changes with the option that you chose:

- **Your own CA:** the key must be ECDSA, and it can't have a passphrase. RSA isn't allowed.
- **Your own server certificate:** the CA key can be ECDSA, or RSA of 2,048 bits or larger.

Under both options, an ECDSA key has to be on the named curve P-256, P-384, or P-521. If you're creating a new CA, use ECDSA P-384.